**Going beyond a single agent with the Claude Agent SDK**

After building one research agent, a developer may want a coordinating agent that directs specialized subagents, governance implemented with hooks and custom commands, and output styles that differ by audience, with executives and technical teams as the example. These multi-agent orchestration topics are covered in the Claude Cookbook's next notebook after its one-liner research agent recipe, which is named `01_The_chief_of_staff_agent.ipynb`.